**Our vendor moved its MCP endpoint from `/v1/mcp` to `/v2/mcp` on the same domain. I updated the agent only. The old credential still applies since the host is unchanged, correct?**

It doesn't. Claude Managed Agents (beta) matches vault credentials to Model Context Protocol (MCP) servers by URL, and the path counts. A credential whose `mcp_server_url` ends in `/v1/mcp` won't match a declared `url` ending in `/v2/mcp`. A different subdomain or a non-default port breaks the match in the same way.

Session creation won't flag the mismatch. With no matching credential, the connection is attempted unauthenticated, and if the server requires authentication, the session emits a `session.error` of type `mcp_authentication_failed_error`. The vault needs a credential whose URL refers to the new endpoint.